**Q: I've written plenty of C++. The PeekMessage loop at the end of the Zoom Video SDK skeleton sample looks like optional boilerplate, so I can drop it, can't I?**

A: Keep it. The Video SDK Windows samples guide in the Zoom plugin for Claude marks the Windows message loop as CRITICAL, and it notes that all the samples include one. After `joinSession`, the loop runs for as long as the app does:

```cpp
while (running) {
    MSG msg;
    while (PeekMessage(&msg, NULL, 0, 0, PM_REMOVE)) {
        TranslateMessage(&msg);
        DispatchMessage(&msg);
    }
    Sleep(10);
}
```

On each pass, the inner loop drains the pending messages with `PeekMessage` and `PM_REMOVE`, calling `TranslateMessage` and `DispatchMessage` on every one. The outer loop then calls `Sleep(10)` before checking again.